**`uploads/<session>/` in Claude Code**

`~/.claude/uploads/<session>/` receives attachments sent to a Claude Code Remote Control session: files attached from the web or mobile app, and photos attached from the mobile app. They stay on your machine until they are older than the `cleanupPeriodDays` retention setting, then Claude Code deletes them. Cloud sessions work differently. An attachment sent to one is stored in that session's own cloud environment and is not saved on your machine.